# Comparing the Example Roles with Zoom Scope Requirements

The partner-built Zoom plugin's authorization-patterns reference (anthropics/knowledge-work-plugins) contains both a list of the scopes that Zoom operations need and an example `ROLES` object for a developer's own backend. Setting them side by side shows what each example role covers.

The `admin` role holds the read and write admin scopes for user, meeting, recording and account. `manager` has `user:read:admin`, `meeting:read:admin`, `meeting:write:admin` and `recording:read:admin`. `user` has `user:read`, `meeting:read`, `meeting:write` and `recording:read`, while `viewer` is limited to `meeting:read` and `recording:read`.

Coverage is decided by `roleHasScope(role, requiredScope)`, which returns false for an unknown role and otherwise applies this test to the role's scopes:

```javascript
roleConfig.scopes.some(scope => {
  if (scope === requiredScope) return true;
  if (scope.endsWith(':admin')) {
    const baseScope = scope.replace(':admin', '');
    if (baseScope === requiredScope) return true;
  }
  return false;
});
```

An admin scope thus satisfies its base form, as `meeting:read:admin` does for `meeting:read`. The last column lists the roles for which the function returns true on the user scope.

| Operation | User scope | Admin (Server-to-Server) scope | Roles covering it |
|---|---|---|---|
| Get own user info | `user:read` | `user:read:admin` | admin, manager, user |
| Get own meetings | `meeting:read` | `meeting:read:admin` | all four |
| Create meeting for self | `meeting:write` | `meeting:write:admin` | admin, manager, user |
| List own recordings | `recording:read` | `recording:read:admin` | all four |
| Delete own recording | `recording:write` | `recording:write:admin` | admin |
| Access own phone | `phone:read` | `phone:read:admin` | none |
| Manage phone settings | `phone:write` | `phone:write:admin` | none |

No example role lists a phone scope, and the `user` role lacks `recording:write`, the scope for deleting one's own recording.